At a veterinary clinic chain, an appointment-reminder agent runs a script that summarizes visit notes by calling the Claude API with the company's own key. The script runs inside a `limited` Claude Managed Agents cloud sandbox (Managed Agents is in beta). Since the key belongs to the organization that runs the session, the main migration left it alone, and the developer wants to finish the cleanup.

That cleanup is its own task with two parts. First, relocate the calls that still use the key. If the agent needs the summary mid-session, a narrow custom tool that the application runs, and whose input it checks, can make the call. Other calls can run from the developer's machine, CI or servers. Second, take the key out of the sandbox. The agent's tool settings, approvals and budget do not apply to calls that sandbox code makes with the session organization's credential.